An organization weighing whether to apply for access to Claude Mythos 5 (`claude-mythos-5` on the Claude API, released June 9, 2026, verification required) may first want to see how its safety was evaluated and which deployment decisions were made. That material appears together with the coverage of Claude Fable 5, which is the same model. The joint document is the Claude Fable 5 and Claude Mythos 5 system card, found at https://www.anthropic.com/claude-fable-5-mythos-5-system-card.